**New to this. I want the normal chat-style Claude Code interface, but in PowerShell ISE I keep getting an error about input and `--print`. Where should I be running it?**

Run `claude` in a real terminal. On Windows, choose Windows Terminal or the PowerShell console rather than PowerShell ISE. Inside an IDE, open the integrated terminal rather than using an output pane.

ISE and some IDE output panes aren't real terminals, and Claude Code needs stdout to be a terminal before it starts the interactive UI. Without one, it switches to the non-interactive mode used by `claude -p`, finds no prompt, and prints `Error: Input must be provided either through stdin or as a prompt argument when using --print`. Redirecting stdout has the same effect.